In January 2025, JetBrains proposed a new way of working with AI tools in its IDEs, in which an agent serves as a project collaborator. Beyond proposing a solution, the agent is capable of exploring the whole project and of running and testing code, and it was designed for tasks of any complexity. JetBrains named this coding agent Junie.